**Is it normal for Claude Fable 5.2 to say almost nothing during a long agent run, and should every app care?**

It happens. Claude Fable 5.2 sometimes writes little user-facing text across long runs of tool calls, and it might make its first tool call without saying what it is about to do. How much that matters depends on the setting: frequent updates count most in interactive use. If yours is interactive, first check that your client receives the model's progress updates. They arrive as `thinking` blocks whose text is empty at the default `thinking.display` of `"omitted"`, so some of the apparent silence may come from the client.